**Did my update delete the token limits?**

*Slightly panicking. On the Claude Opus 5.5 group I set requests per minute to 2000 and cleared input tokens per minute. The response shows no token limits whatsoever. Is the workspace uncapped now?*

No. The Rate Limits API update response lists only the overrides the workspace still has on that group, so yours contains one item:

```json
"limits": [
  {
    "type": "requests_per_minute",
    "value": 2000,
    "org_limit": 4000,
    "source": { "type": "workspace" }
  }
]
```

The cleared type drops out of the array, and types without an override aren't shown; the workspace inherits the organization's values for them. Had you removed every override, `limits` would be empty. To see inherited numbers, list the workspace's limits with `include_inherited=true`. This group also covers Claude Opus 5.6, and updates aren't available on Claude Platform on AWS.